Bing Image Search powers the image search results shown in Claude, and data sent to Bing is subject to Microsoft's privacy policy. On Claude Team plans, image search results are enabled by default. On Enterprise plans they start off, and an Owner or Primary Owner can enable them in Organization settings > Capabilities.